**Adding, browsing and removing files from Rust**

Sending a file to the API through `POST /v1/files` gives back its `FileMetadata`, and the Anthropic Rust SDK names that method `upload` rather than `create`. Seeing which files exist means `GET /v1/files`, answered with a `Page<FileMetadata>` by the `list` method. Taking a file away means `DELETE /v1/files/{file_id}`, answered with `DeletedFile` by the `delete` method. The accessor that holds them is `client.files()`, and their params structs are `FileUploadParams`, `FileListParams` and `FileDeleteParams`.

```rust
// params: FileUploadParams
client.files().upload(params).await // FileMetadata
```